An account manager sent a customer three questions about a job and has heard nothing back. She assumes the silence means the customer is out, and she also has a second inquiry that the customer has since replaced with a newer revision.

The quote-build skill in Claude for Manufacturing handles these through `inquiry_state`, a field on the intake form. It is a different axis from the bid decision, and the skill names reading it as a decision as the error to avoid.

The replaced inquiry is `superseded`, which blocks: a later revision exists, and that one should be quoted. The quiet inquiry is `stale`, which does not block and never means declined. It means only that the customer went quiet on open questions. The skill allows two responses: quote with exclusions naming those questions, or do not quote. Treating the silence as a no is ruled out.